**Q:** What symptoms tell me that Claude's thinking needs adjusting? I don't want to fiddle with settings for no reason.

**A:** Four signs justify changing adaptive thinking, the Claude API feature where a supported model such as Claude Opus 5.6 decides per request whether and how long to reason:

1. Long reasoning shows up on requests that don't need it.
2. A request that needed care gets a quick, shallow answer.
3. Only some turns of a conversation are hard.
4. The model you call answers without thinking unless you ask it to.

For the first two, change the effort level, then add prompt guidance if needed. For the third, steer the individual turn. For the fourth, set `thinking` to `{"type": "adaptive"}` in the request.